# Design note: why MCP Events has three delivery modes and requires none

**Context.** SEP-3415, the Final proposal for the Model Context Protocol's Events extension (created 2026-10-05), had to decide how event occurrences travel from server to client. This note describes the accepted design, and the current specification governs anything changed since.

**Decision.** The extension defines poll, push and webhook delivery, although MCP normally offers one way to do a thing.

**Reasoning.** The deployment topologies that events must reach are disjoint, so removing any mode would strand a real population. Pushing is impossible for a serverless server, receiving webhooks is impossible for a client behind NAT, and polling is the wrong choice for a battery- or cost-sensitive client.

**Accepted cost.** Specification and SDK surface grow roughly threefold. There are also two placements for the cursor (the opaque, server-defined value used to resume after a disconnect) and two subscription lifecycles.

**Rejected alternative.** The proposal could have defined one mode and let proxies synthesize the other two. Every deployment that does not fit the chosen mode, which is most of them, would then depend on an always-on, trusted intermediary that holds cursors and webhook secrets.

**Related decision.** No mode is mandatory. Universal compatibility is attractive, but any mandate would load an unacceptable burden onto implementers:

- Poll needs a history or a buffer.
- Push needs a held connection.
- Webhook needs outbound HTTP and hardening against SSRF (server-side request forgery).

The extension is also already opt-in.

**Revisit condition.** Both decisions may be reopened if real deployments converge on a common subset of modes.